**Making tool results usable for follow-up calls**

"Showing 10 of 847 results. Refine the query to narrow down." is an example of how an MCP tool can cut a huge payload and disclose the cut. Three other habits go with it: confirm a mutation briefly, as in "Created issue #123"; pass along any IDs needed for later calls; and serialize structured data with `JSON.stringify(result, null, 2)`. All four follow from Claude reading whatever the tool places in `content[].text`, and they form the "Do" list on return shapes in the tool-design reference of the `mcp-server-dev` plugin's `build-mcp-server` skill.